**Designing our rollout of self-hosted workers for Claude Managed Agents. What are the actual architecture decisions?**

There are two, for this beta feature.

1. **How the worker claims work.** An always-on worker polls the queue continuously. A webhook-triggered worker starts polling when an event wakes it.
2. **Where each session runs.** In process means that the claiming worker runs the tool calls itself. Sandbox per session means that a poller launches a fresh sandbox for every claimed session.

The self-hosted sandboxes quickstart has already picked one answer for each: a single `ant` CLI worker that polls continuously and runs every session in one process. That is always-on plus in process. Treat it as one combination among several, and decide both questions for your own deployment.